**We use the Anthropic-managed Claude offering on Google Cloud. How do I tell the token counter which project and workspace I mean?**

Both go into the URL itself. For Google Cloud (Anthropic managed), the count_tokens endpoint from the Claude API beta reference takes a POST at:

```
https://claude.googleapis.com/v1/projects/$ANTHROPIC_GOOGLE_CLOUD_PROJECT/locations/global/workspaces/$ANTHROPIC_GOOGLE_CLOUD_WORKSPACE_ID/invoke/v1/messages/count_tokens
```

Your project follows `projects/`, the location is `global`, and your workspace ID follows `workspaces/`. After `invoke` comes the familiar `/v1/messages/count_tokens` path. This address is specific to the Anthropic-managed option. The Google-managed option counts tokens through a different host, `aiplatform.googleapis.com`, so confirm which one you are on.